**Q: What stops my read-modify-write on a Managed Agents memory from wiping out a change that landed between my read and my write?**

A `content_sha256` precondition on the update. Claude Managed Agents memory stores (beta) support optimistic concurrency: when you update a memory, you send along the hash of the content you read, and the update is applied only if the stored content still has that hash. If an agent session or another client changed the memory in the meantime, the hashes differ and your write doesn't replace theirs.

On a mismatch, your copy is stale. Read the memory again, redo your edit on the content that is there now, and retry the update with the hash from that fresh read.